A smart home app uses Claude in two places: it returns a daily energy report that the interface renders field by field, and it calls a function that sets thermostats. Missing fields break the report, and malformed arguments break the function, so the developer wraps both in retry logic.

Structured outputs, launched in beta on November 14, 2025, guaranteed that Claude's responses conformed to a schema. It had two forms: JSON outputs for structured data responses, which fits the report, and strict tool use for validated tool inputs, which fits the thermostat call. At that launch it was available for Claude Sonnet 4.5 and Claude Opus 4.1 and was enabled with this beta header:

```
structured-outputs-2025-11-13
```

On January 29, 2026, it left beta on the Claude API for Claude Sonnet 4.5, Claude Opus 4.5 and Claude Haiku 4.5, with no header required there.